Imani uses one desktop machine only for firmware work. Her claude.ai account holds many writing and presentation instruction sets that she wants on her laptop but finds distracting here, and she has been deleting the downloaded folders by hand.

Claude Code has a setting for this. Skill sync downloads the skills enabled for a claude.ai account into signed-in terminal sessions, and setting `syncClaudeAiSkills` to `false` in user settings stops those downloads in that machine's terminal sessions:

```json
{
  "syncClaudeAiSkills": false
}
```

Imani adds the key to her user settings on the firmware desktop and leaves her laptop's settings alone. An organization can set the same `syncClaudeAiSkills` key in managed settings.